A freight company runs an internal shipment-tracking MCP server and has connected it to Claude Enterprise through an MCP tunnel. Dispatchers click to connect, but sign-in never completes. The company's identity provider, which acts as the OAuth authorization server for the MCP server, can be reached only from the office network.

The cause is that Claude itself has to call the authorization server during sign-in, and it can't reach one that is confined to a private network. Members therefore can't sign in from Claude. The fix is to send Claude's calls to the authorization server through the MCP tunnel too, alongside the traffic to the MCP server.

Some deployments can skip this setup. It is unnecessary when three conditions all hold: the authorization server is public, it publishes public endpoint URLs, and it has no source-IP allowlist that blocks Anthropic.